A solo developer sells a scripting assistant for CAD software. When her Claude agent hits a tricky geometry problem, she copies the transcript by hand into a stronger model and pastes the plan back.

Claude Platform has this pattern built in as the advisor strategy: an executor model runs the loop and escalates hard decisions to a stronger model for plans and corrections. How to turn it on depends on where the agent runs. For direct requests, add the advisor tool, a beta feature, to the request. On Claude Managed Agents, give the session an advisor. Claude Code can also escalate hard decisions with the advisor tool, as described at https://code.claude.com/docs/en/advisor.

An advisor helps only when the executor consults it, and the tool's definition adds about 1,000 prompt tokens per request, so she should measure the consult rate on her own tasks.